Adding a title, description or category is an extra chore for a creator who has already finished making the content itself. That reasoning accounts for the metadata gap on Scribd, where people upload documents, and SlideShare, where they upload decks. It comes from Steve Neola, Scribd's Senior Director of Product, who offered it in Anthropic's case study about how Scribd, Inc. uses Claude to create metadata for user uploads.